**Alerting all SSH users without losing Claude Desktop's policy**

An administrator who wants alerts for everyone running Claude Desktop SSH remote sessions on one host adds the alert hooks to that host's Claude Code managed settings, found on Linux at `/etc/claude-code/managed-settings.json`. This has a side effect by default: the policy supplied by Claude Desktop is replaced, even when hooks are the only content. To keep that policy in force beneath the host's own, give `parentSettingsBehavior` the value `"merge"`.